**Wouldn't retrying failed attempts cost more than just getting it right the first time at high effort?**

In Anthropic's internal, directional tests it cost less. Running every task at `low` effort and re-running only the failures at `high` cost about 40% less than running everything at `high`, and the pass rate was the same. Tasks that pass at `low` never pay for a `high` attempt. The condition is that you can check Claude's outputs with a test suite or a verifier, because that check decides which attempts get repeated. Your saving will depend on your own tasks, so measure cost and pass rate both ways on a sample.